A vendor sells an onboarding chatbot that customers run with their own Claude API keys. For some customers the API refuses to hold the conversation server-side, and the TypeScript code throws instead of answering.

The bot uses the SDK helper for message threads (beta, `@anthropic-ai/sdk` 1.2.0 or later). By default the helper lets `thread_unsupported_request` and `thread_fingerprint_mismatch` errors reach the calling code. Creating it with `continue_unthreaded` changes the first case: the helper sends that turn and every later one without `thread`.

```typescript
const thread = client.beta.messages.thread({
  model: "claude-opus-5-6",
  max_tokens: 16000,
  unsupportedRequestBehavior: "continue_unthreaded",
});
```

Python spells it `unsupported_request_behavior="continue_unthreaded"`, and the spelling differs per language. A `thread_fingerprint_mismatch` is the 400 returned when a fixed field such as `model` changes within a thread. Changing such a field takes a new thread.